A fully dark screen shows that a Cardputer-Adv has entered download mode for flashing, while a reboot into UIFlow means BtnG0 was let go too soon. The two buttons involved, BtnG0 and BtnRST, are small, flush-mounted and located on the back. The order is to hold BtnG0 down, tap BtnRST briefly and release it first, continue holding BtnG0 for roughly 1 more second, then release it. During FLASH these steps are prompted by `onboard.py:_wait_for_download_port`, part of the m5-onboard skill in Anthropic's cwc-makers plugin.